**Our MCP server `docs` ships several skills. One of them, `pdf`, I don't want in Claude Code at all. Do I have to block the lot?**

No. Add this permission rule to `deny`, and only the `pdf` skill is blocked:

```text
Skill(docs:pdf)
```

If you later want every skill from `docs` blocked, put this rule in `deny` instead:

```text
Skill(mcp__docs__*)
```

The wildcard rule also blocks skill commands that a user types, such as `/docs:pdf report.pdf`, and it requires Claude Code v2.1.331 or later. In the terminal, `/permissions` is where you add either one. Neither rule stops normal resource reads, so Claude can still read the MCP resources that `docs` exposes.